A financial-modeling tool's developer tuned his assistant to a high effort level on `claude-opus-5-5`. Editing other model settings never disturbed that level. After he moved the assistant to `claude-opus-5-6`, the stored level was no longer the one he had picked.

The assistant is an agent on Claude Managed Agents (beta). Normally, sending `model` in an agent update replaces the entire stored object. `effort` is the single exception, and its behavior depends on the model `id`. If the `id` stays the same, an omitted `effort` leaves the stored level alone. If the `id` changes, an omitted `effort` resets to the new model's default.

When switching models, he should therefore state the level again. With the Python SDK:

```python
client.beta.agents.update(
    agent.id,
    version=agent.version,
    model={"id": "claude-opus-5-6", "effort": "high"},
)
```